**Limiting a plugin to one team: how do I identify the team?**

*I want an installation setting for our design group in Claude Enterprise. I searched the Plugins API for a groups endpoint so I could look the group up and found nothing. Do I use its name?*

Use its ID. Installation settings, which control who can use an organization-owned plugin, identify a group by an `rbac_group_` ID. The Plugins API covers five resources (plugins, plugin versions, installation settings, shares, and plugin marketplaces), and groups are not among them. The IDs come from the group endpoints of user management.

Find the design group's `rbac_group_` ID there, then set the group's installation setting with an Enterprise Admin API key (`POST` endpoints accept the `write:plugins` scope):

```
POST /v1/organizations/plugins/{plugin_id}/installation_settings/{target}
```